An IT administrator has turned on `CLAUDE_CODE_ENABLE_GATEWAY_MODEL_DISCOVERY=1` so that Claude Code's `/model` picker is populated from the `/v1/models` endpoint of the company's Anthropic-compatible gateway, the one `ANTHROPIC_BASE_URL` points at. The gateway serves more models than she wants staff to choose from, and so far she has only posted a list of approved ones in the team chat.

The `availableModels` allowlist enforces that list. Discovered models are filtered by the `availableModels` list a session receives, and she delivers it through MDM or a managed settings file.

Her organization also uses server-managed settings, which can take precedence over those. So she first checks where server-managed settings apply and then sets the same `availableModels` list there too.